Managed Agents: Linear is one of the projects in Anthropic's claude-quickstarts repository. It provides an agent inside Linear that you can reach in two ways, by @mentioning it or by assigning it, and a Claude Managed Agent backs it. Installation goes through Linear OAuth with this setting:

```
actor=app
```